A newsroom developer has many skills installed, but her fact-checking agent should use just two of them. She first tried a pattern with an asterisk, and the script failed before anything started.

The `skills` option of `ClaudeAgentOptions` in the Python Agent SDK limits the main agent's skills. It accepts `"all"`, which enables every discovered skill, or a list of skill names. Names must be exact. From Python Agent SDK 0.2.129, malformed and wildcard-form names are rejected with a `ValueError` before the Claude Code process starts.

```python
options = ClaudeAgentOptions(
    skills=["check-quotes", "check-dates"],  # her own skill names
    tools=["Bash", "Skill"],
)
```

Because she also passes `tools`, she includes `"Skill"` in that list. With `skills` set and `setting_sources` unset, only user and project settings load.